**The `middleware:` argument for `X-Api-Key` in Ruby**

`middleware:` on `Anthropic::Client.new` takes a lambda that can rewrite requests. In the Anthropic Ruby SDK release for Claude API version `2026-10-21`, which sends the API key as `Authorization: Bearer`, the lambda below moves the key to `x-api-key` for a proxy or gateway that reads it there. Its first line passes a request on untouched when it doesn't carry the key, such as one redirected to another origin.

```ruby
send_x_api_key = lambda do |req, nxt|
  next nxt.call(req) unless req.headers["authorization"] == "Bearer #{api_key}"
  nxt.call(req.with(headers: {**req.headers.except("authorization"), "x-api-key" => api_key}))
end

client = Anthropic::Client.new(api_key: api_key, middleware: send_x_api_key)
```